# How to clean up Claude Opus 5 output, in order of preference

Two symptoms can appear when `claude-opus-5` runs on the Claude API with this configuration, which turns thinking off:

```json
{
  "thinking": {"type": "disabled"},
  "output_config": {"effort": "high"}
}
```

The configuration itself is valid. Claude Opus 5 takes `"disabled"` at `high` effort or lower, as Claude Haiku 5.5 does, while Claude Sonnet 5.5 takes `"between_tools"` under the same limit.

**Step 1: Identify the symptom.** Read the text of the reply. Claude Opus 5 with thinking off can include internal tags such as `<thinking>`, or it can spell out a tool call as text.

**Step 2: Treat a tool call in text as not executed.** Such a call never runs. It also remains in the history, so later turns carry it along.

**Step 3: Prefer adaptive thinking at lower effort.** This is the recommended fix for both symptoms. For example:

```json
{
  "thinking": {"type": "adaptive"},
  "output_config": {"effort": "low"}
}
```

`low` is one possible choice; the recommendation is a lower effort level than before.

**Step 4: Edit the prompt if thinking must remain off.** Search the prompt for lines such as "skip your reasoning" or "answer without thinking", and delete them. They look like reinforcement for the setting, but instructions that tell the model not to think make the tags more likely. Apply the same edit to prompts used with `"between_tools"` on Claude Sonnet 5.5, where this effect holds too.